**Seeing what happened to a request's input**

The Claude beta Messages API keeps a record of two situations that affect a request's input. In the first, the API changed the input before the model saw it. In the second, a block failed a binding check but was passed to the model without modification. Both are reported as entries of `input_transformations`, and a developer reads `type` to learn which situation an entry describes. Each entry is either a `BetaThinkingDroppedInputTransformation` or a `BetaThinkingMismatchAllowedInputTransformation`, and the union of the two is named `BetaInputTransformation`.